Varying effort turn by turn on Claude Haiku 5.5 requires adaptive thinking. A 400 error after sending a per-message `output_config.effort` with a new level is what happens when thinking has been turned off with `thinking: {"type": "disabled"}`, since effort cannot change mid-conversation in that mode. On platforms that support per-message effort, the fix is to omit the `thinking` field or to send the adaptive type:

```
thinking: {"type": "adaptive"}
```